Hundreds of product records at an outdoor gear brand have blank fields for things like material and weight. Kenji, the catalog manager, knows those items are hard for shoppers to find, and editing them one by one would take weeks.

The Merchkit plugin for Claude is built to enrich a catalog at scale. It can create and update products and attribute values either one at a time or in bulk. Merchkit's Claude marketplace listing says Claude can fill the gaps that make products invisible to shoppers and to AI agents. Kenji could connect Merchkit, ask Claude to work on the incomplete records, and update many of them together. Merchkit's listing adds that each write tool previews the exact change first and writes nothing until he confirms, so the bulk edit still passes through his review.